Some metrics backends don't display OpenTelemetry resource attributes, which hides the machine details that Claude Code v2.1.326 or later exports under `OTEL_RESOURCE_INCLUDE_HOST=1`. The events and traces (beta) still hold them in their resource block. To get a machine name onto metric datapoints, write it into `OTEL_RESOURCE_ATTRIBUTES`, whose keys are included on datapoints by default. Users of the `prometheus` exporter have a direct route: the `host_name` and `host_id` labels on the `target_info` metric.